`/variance-analysis` is one of the skills in the Finance plugin for Claude Cowork. It decomposes financial variances into their drivers and supplies narrative explanations along with waterfall analysis. It sits in the plugin beside `/journal-entry`, which handles a different job: preparing month-end journal entries with debits, credits and supporting documentation.